**Mandatory security requirements for MCP resources**

The MUST-level security rules for resources in the Model Context Protocol (MCP) specification, version 2026-07-28, are three in number:

- Servers validate all resource URIs.
- Binary data is properly encoded.
- Servers sanitize file paths when serving `file://` resources, to prevent directory traversal attacks.

Resources are data that servers expose to clients, each under a unique URI, and `file://` is the scheme for those that behave like a filesystem. Access controls and permission checks are separate measures with the weaker SHOULD status.